**Handover letter to the next maintainer of our tagging script**

Dear colleague,

You're inheriting the Python script that puts cost codes on our claude.ai projects. It uses project tags, which are key and value labels such as `cost_code` set to `CC-4410`, through the Claude Enterprise Admin API (beta, header `ce-project-tags-2026-10-09`). Most of my time on it went into project IDs, so I'll start there.

Don't search for a call that lists projects among the project tag endpoints, because there isn't one. Every ID has to come from somewhere else, and the prefix tells you which kind of project you hold.

An ID beginning with `chan_` belongs to the new projects experience, where a project is a single ongoing conversation in which Claude coordinates related work. These are easy to collect. Ask anyone who can open the project to look at its URL and send you the text that follows `/project/`, stopping at any question mark.

An ID beginning with `claude_proj_` belongs to a classic project, the kind that bundles chats. People will paste you the ID from a classic project's URL, and it is a different identifier from the one these requests need. Get the right one from a CSV export in claude.ai, the Analytics API (our key needs `read:analytics` for that) or the Compliance API.

The script doesn't branch on the prefix, since both forms go in the same argument:

```python
client.beta.organization.apps.projects.tags.update(
    project_id,  # "chan_..." or "claude_proj_..."
    tags={"cost_code": "CC-4410"},
)
```

Finally, remember what the Enterprise Admin API key can touch. It reads and sets tags on private projects as well, which is further than any one person reaches, so check IDs before a run.

Good luck with it.